A freelance web developer works with Claude in his terminal and wants it to reach the chat workspace he shares with a client. He needs the exact commands.

For the Claude Code CLI, the Slack plugin is installed by cloning its repository locally and then loading that folder as a plugin:

```bash
git clone https://github.com/slackapi/slack-mcp-plugin.git
cd slack-mcp-plugin
claude --plugin-dir ./
```

The first command copies the `slackapi/slack-mcp-plugin` repository to his machine. The second moves into the cloned folder. The third runs `claude` with `--plugin-dir ./`, which points at the current directory. When the plugin loads, the Slack MCP server (Slack's hosted server for search, messaging, canvases and user profiles) is configured automatically, and he is prompted to authenticate via OAuth. The workspace administrator must have approved MCP integration for the feature to be usable.